No `await` keyword appears in the Python example for a first Claude API request. A plain assignment captures the result of `client.messages.create` on an `anthropic.Anthropic()` client, with `model`, `max_tokens` and `messages` given as keyword arguments. A loop then prints the text of every `"text"` block in `message.content`. The quickstart saves a program of this shape as `quickstart.py` and starts it with `python quickstart.py`.

```python
import anthropic

client = anthropic.Anthropic()

message = client.messages.create(
    model="claude-opus-5-6",
    max_tokens=1000,
    messages=[{"role": "user", "content": "How is cheese made?"}],
)

for block in message.content:
    if block.type == "text":
        print(block.text)
```